**Q: Which plans include Claude Science? Does every paying organization get it?**

Claude Science, which adds scientific research tools to Claude, requires one of five plans: Pro, Max, Ultra, Team or Enterprise. Being on one of those plans doesn't guarantee access, though. Claude Science is in beta, and two groups can't get it yet: some Enterprise organizations, and organizations whose data and compliance configuration isn't supported yet.

On Team and Enterprise plans there is one more condition. An Owner has to turn Claude Science on, which becomes possible once it is available for that organization.